`/audience-health` is one of five slash commands (commands whose names begin with a slash) in the ActiveCampaign plugin for Claude. It analyzes three things: contact list health, engagement levels and data quality. According to the plugin's listing in the Claude marketplace, the analysis comes with cleanup recommendations.